A customer of a bookkeeping app complains that the agent miscategorized a month of receipts. The developer needs to retrace that run. Separately, the founder asks how much that session consumed. The app's own logs hold only the final answer.

Claude Managed Agents answers both questions through the session viewer feature. It consists of a session viewer in the Claude Console and per-session usage totals, which together show what an agent did and what it used.

The developer opens the session in the Claude Console to review the agent's actions on the receipts. The usage totals, kept for each session, give the founder a figure for that one run. Neither answer requires extending the bookkeeping app's logging first.